The `effort` setting, passed inside `output_config`, steers how hard Claude Sonnet 5.5 thinks when it uses extended thinking, the reasoning it does before a final answer. It accepts five values: `"low"`, `"medium"`, `"high"`, `"xhigh"` and `"max"`. A request that does not set it gets `"high"`. On this model, effort is the control to use rather than a token budget for thinking. With the Anthropic Python SDK:

```python
response = client.messages.create(
    model="claude-sonnet-5-5",
    max_tokens=16000,
    thinking={"type": "adaptive"},
    output_config={"effort": "medium"},
    messages=messages,
)
```